Your team may already have a checklist that drafts must pass, a policy document that incoming files are held to, or a filing list whose items each need a verdict. Any of these can serve directly as the basis for a review by Claude Tag in Slack, because it accepts the material a team already relies on as its review criteria. A launch announcement could be checked against the existing review checklist, for example, and a folder of vendor documents against an existing policy.